Bianca's gateway team asks that every Claude Code request carry a team label and a project label. She pastes the two labels from a formatted wiki page, and her requests start failing with an error that points at the second pair.

The variable for such labels is `ANTHROPIC_CUSTOM_HEADERS`, which adds custom headers to Claude Code's requests. Each header uses the `Name: Value` format, and multiple headers are separated by newlines:

```bash
export ANTHROPIC_CUSTOM_HEADERS="X-Team: payments
X-Project: checkout"
```

Her failure came from the paste. In Claude Code v2.1.227 or later, a name or value containing a character that an HTTP header can't carry, such as a curly quote or a zero-width space, makes the request fail. The error identifies the offending pair by its position, so Bianca retypes the second header by hand and relaunches `claude`.